Ravi manages a mobile banking product and dislikes memorizing commands. He asks a colleague whether Claude can bring design expertise to a conversation without being told to run a specific workflow.

With the Design plugin from anthropics/knowledge-work-plugins, it can. Alongside its slash commands, the plugin includes skills, which are domain knowledge that Claude uses automatically when relevant. There are six of them: `design-critique`, `design-system-management`, `ux-writing`, `accessibility-review`, `user-research` and `design-handoff`.

The difference lies in who starts the work. A slash command such as `/critique` is an explicit workflow that Ravi would invoke himself, while a skill needs no such step from him. Claude draws on a skill when the subject at hand calls for it.